`skill_name_taken` is returned with status `409` by the Plugins API, which manages plugins in Claude Enterprise organizations. It applies to a plugin in the library marketplace when one of the plugin's skills has the name of an organization skill. The conflicting name is given in `details.skill_name`. There are two fixes: retry with an upload or a version that contains no skill of that name, or remove the organization skill in claude.ai.